# Worked example: enabling spreadsheet analysis in Chat without Unified Claude

An admin manages devices running Claude Desktop on third-party (3P) where `desktopHome` is unset and Unified Claude (the combined experience of chats and tasks) is off. Users want Claude to parse attached spreadsheets in Chat.

**First attempt.** The admin turns on `chatAdvancedFileAnalysisEnabled` and nothing changes. The key, off by default, allows code execution in the advanced file analysis sandbox on attached files and, within a project, on files in the project's folders. It has no effect unless Chat is enabled.

**Enabling Chat.** The admin sets `chatTabEnabled`, also off by default, to `true`, which makes Chat available. In this state the app starts or continues a Chat conversation only while the key is `true`, so switching it off later would also block the conversations that users had already created.

**Adding network access.** The devices update to Claude Desktop 2.42304.0, the minimum version for sandbox network access. One user reopens an older conversation, and Claude says that the sandbox has no network access. The admin tells the user to start a new conversation, which is the fix for this case.

**A plugin tool.** A plugin adds a command-line tool to the sandbox, and the admin wonders whether the tool's hosts must go into `allowedEgressHosts`, the list of hosts open to sandbox commands. They don't have to. A tool added by a plugin can reach the hosts that its plugin declares. Other commands stay limited to the list, and by default they run without an approval prompt.